**The primary owner moves on; does the Slack configuration key expire with them?**

It doesn't. A nightly audit of Claude's Slack channels keeps authenticating after the person who created its key departs, because the key is the organization's property. The credential with this behavior is the Enterprise Admin API key, which authorizes requests to the Claude Tag API (beta, available only to Claude Enterprise organizations). Since a departure doesn't disable it, the key must stay unshared and out of source control.